A contractor scoping a migration for an insurance client needs to know what phases the work has before quoting a timeline. The single-agent-loop skill from Anthropic's anthropics/single-agent-loop-kit repository, which moves a router-and-subagents system toward one agent loop, lays out six steps, each in its own file:

```text
0. Audit           steps/00-audit.md
1. Baseline        steps/01-baseline.md
2. Merge           steps/02-merge.md
3. Fold            steps/03-fold.md
4. Keep as a tool  steps/04-as-tool.md
5. Upkeep          steps/05-upkeep.md
```

For her estimate, the important detail is that steps 2 to 4 are not done once each. They repeat, once per row of the plan, so a longer plan means more rounds of merging, folding or converting a subagent into a tool. The skill also tells Claude to read only the file for the step it is on.